**My own Claude Code cloud environment is on Limited network access. I figure I must allowlist each MCP connector's host, or it gets blocked?**

You don't need to. In your own environments, the MCP connectors you enable work without adding their hosts to the **Allowed domains** field, because connector traffic travels through Anthropic's servers and doesn't go through the session's network allowlist.

It follows that the domain list isn't how you restrict connectors there. To limit which tools Claude can reach, turn off any connector you don't need.

Shared environments are the exception. In one set to **None**, or ever saved at **Limited** with **Allow package managers** cleared, sessions can start without the connectors whose hosts aren't listed.